**An old tutorial says Claude's Files API needs `anthropic-beta: files-api-2025-04-14`. Do I still have to send that? And will our existing service break if we leave it in?**

No on both counts. The Files API has left beta and requires no beta header, so new code can omit it.

For existing code, migrating off `files-api-2025-04-14` is optional. Requests that still carry the header continue to work and continue to return the beta response shapes, so your service behaves as before until you change it.

Removing the header is what switches the shapes. The list response, for example, goes from `{ data, has_more, first_id, last_id }` to `{ data, next_page }`, so update your pagination when you drop it.